`ZOOM_VERIFICATION_TOKEN` is the environment variable that holds the webhook secret token in the Team Chat webhook guide of the partner-built Zoom plugin, part of Anthropic's knowledge-work-plugins repository. That token is the secret used to verify Zoom's webhook signatures. The guide says to read it through `process.env` and marks a secret written directly into source code as bad practice:

```javascript
// ✅ GOOD
const SECRET_TOKEN = process.env.ZOOM_VERIFICATION_TOKEN;

// ❌ BAD - Hardcoded secret
const SECRET_TOKEN = 'abc123xyz';
```